A maths tutor named Tomás is choosing a Claude subscription for himself. One thing matters to him: he wants a personal page under a name he picks, where he can share what he has made. Before paying, he asks which plans give him that and how finished it is.

The feature he is describing is Claude profiles and usernames. Two plans include it, Max and Ultra, and it is listed for individual accounts, which matches Tomás's situation as a single subscriber. Its status is beta on both plans, according to Anthropic's changelog entry of December 15, 2026, which added Max alongside Ultra. With either plan, Tomás could choose a unique @name and share his artifacts on his own profile, at a link like claude.ai/u/your-username.